**Q: I don't speak Japanese, and a colleague told me that Code w/ Claude 2026 Tokyo was mostly in English anyway. Is she right?**

Yes, she is. Sessions at Code w/ Claude 2026 Tokyo ran primarily in English. Some were given in Japanese, and the agenda marked those as "presented in Japanese". Examples are "How to integrate Claude into your daily life", "The last mile is the spec" and "Code less, query more with sub-agents and data". Live simultaneous interpretation was available in both directions throughout the event, so English speakers could follow Japanese sessions and Japanese speakers could follow English ones. Office hours were held in English.